Two oddities turn up in a C# training simulator for lab technicians that runs on `claude-opus-4-8`. A network trace shows no traffic after the streaming call is made, and occasionally the saved answer for a question is the answer to the question before it.

Both follow from how the C# helper for message threads works. Message threads are a beta feature (header `message-threads-2026-08-12`) that keeps the conversation on the server. `thread.SendStreaming(...)` streams a turn, but the request goes out only when the code starts reading the stream. Once the stream has been read to its end, `thread.LastMessage` holds the finished response.

The repeated answer points to a refusal, a response with `stop_reason: "refusal"`. After one, `thread.LastMessage` still returns the previous turn's response, or nothing if this was the first turn. The simulator should detect the refusal in the stream's events while reading them.